Henrik's weather-station server shows up in Claude with all its tools listed, but he has never seen a request travel from a conversation to his machine and back. He wants proof that the whole path works.

The proof is a real tool call through his custom connector, the MCP (Model Context Protocol) server he added to Claude by URL. In a Claude chat, Henrik turns the connector on from **+ > Connectors**. He then asks for something that needs one of its tools, such as yesterday's rainfall at his north station, and approves the call when Claude asks. Two checks follow. On his server, he confirms that the request arrived with the arguments he expected, here the right station and date. In Claude, he confirms that the result reads well to the person who asked for the rainfall figure.